Muting oneself and muting another participant use the same Zoom Windows Meeting SDK method, and only the first argument changes. To mute a specific user, an app calls the audio controller with that person's ID, as in `audioCtrl->MuteAudio(userId, true)`. To mute itself, it passes zero:

```cpp
audioCtrl->MuteAudio(0, true);
```

The Zoom plugin's guide to the SDK lists this among its common controller patterns under the rule that a user ID of 0 often means "self".